# How to send Claude Code events to a SIEM

A SIEM is the security monitoring system that ingests Claude Code's OpenTelemetry events. These steps don't apply to sessions that export to the Enterprise Admin Console's collector. For those sessions, forward events to the SIEM from that collector.

**1. Pick the destination.** Set `OTEL_EXPORTER_OTLP_LOGS_ENDPOINT` to the SIEM's OTLP receiver, or to an OpenTelemetry Collector that forwards to the SIEM's native ingest API.

**2. Decide on tool detail.** `OTEL_LOG_TOOL_DETAILS=1` adds command strings, server and tool names, and tool input to the audit events. Those fields can hold the same sensitive content as the session itself, so enable the variable only when the collector is approved to hold that content.

**3. Add the variables to managed settings.** This block exports events only and includes full tool detail for MCP and Bash auditing:

```json
{
  "env": {
    "CLAUDE_CODE_ENABLE_TELEMETRY": "1",
    "OTEL_LOGS_EXPORTER": "otlp",
    "OTEL_LOG_TOOL_DETAILS": "1",
    "OTEL_EXPORTER_OTLP_LOGS_PROTOCOL": "http/protobuf",
    "OTEL_EXPORTER_OTLP_LOGS_ENDPOINT": "https://siem.example.com:4318/v1/logs",
    "OTEL_EXPORTER_OTLP_HEADERS": "Authorization=Bearer your-siem-token"
  }
}
```

Replace the example host and `your-siem-token` with your own values.

**4. Confirm delivery.** Start a session under this configuration, submit a prompt, and search the SIEM for the `claude_code.user_prompt` event.

**5. Debug if the search is empty.** Run `claude --debug-file <path>` and read the log written to that path. Export failures appear there as `[3P telemetry]` errors, where 3P stands for third-party.